Poe by Quora was described in Anthropic's February 17, 2026 article as one of the largest multi-model AI platforms, giving millions of users access to over 200 models through a single interface. Internal teams at Quora tested Claude Opus 4.6 with dynamic filtering, the web search feature that filters results with code. Gareth Jones, Product and Research Lead at Quora, said it "achieved the highest accuracy on our internal evals when tested against other frontier models."